**Q: I want to know where each of our Claude plugins came from and whether anyone uses them. Does the admin view show that?**

It does. In a Claude Team or Enterprise organization, each row of the **Inventory** table in **Organization settings > Plugins & skills** (or the **Plugins** page) includes:

* **Name**: the item's name, plus its creator if a member made it
* **Source**: the marketplace or repository it comes from, or **Member** for a member-created item
* **Capabilities**: the connectors and tools it uses
* **Audience**: who can use it, such as everyone or specific groups
* **Users (30d)**: how many people in your organization used it in the last 30 days

One more column shows **Security scan** when security scanning is on and **Version** otherwise.